With `fallbacks` set, the Claude API handles a policy decline itself. This beta, server-side parameter lists a fallback model, such as `claude-opus-4-8` behind `claude-fable-5-2`, and when the first model declines, the API re-runs the same request on that model inside the same call. The client sends no second request. If the final response still has `stop_reason: "refusal"`, the whole chain refused. The parameter is rejected by the Batches API, unavailable on Amazon Bedrock, Vertex AI and Microsoft Foundry, and not listed for Claude Platform on AWS.